**Sample system prompt text for mixed execution tools**

A system prompt for a Claude API application that offers both the code execution tool and client-side execution tools should address four things: the lack of shared state, the purpose of `code_execution`, the purpose of client tools such as bash, and how results travel between them. This wording covers all four:

```text
When multiple code execution environments are available, be aware that:
- Variables, files, and state do NOT persist between different execution environments
- Use the code_execution tool for general-purpose computation in Anthropic's sandboxed environment
- Use client-provided execution tools (e.g., bash) when you need access to the user's local system, files, or data
- If you need to pass results between environments, explicitly include outputs in subsequent tool calls rather than assuming shared state
```